# Questions and answers on Claude's zoom tool

The zoom tool described here comes from the Claude Cookbook recipe published November 22, 2025. It is a custom tool, written with the Anthropic Python SDK's beta `tool_runner`, that crops an image region and returns it magnified to Claude. `ask_with_zoom_tool()` is the recipe's wrapper function around the loop.

**Can one question cover two charts?**

Yes. The wrapper takes a list of images as well as a single one:

```python
ask_with_zoom_tool([chart_image, other_chart], "Which of the two charts has more categories?")
```

The tool's optional `image_index` parameter says which image to crop. Counting starts at 0 for the first image, 1 is the second, and the numbering continues from there.

**What happens if Claude keeps zooming and never answers?**

The runner stops at `max_iterations`, which the recipe sets to 20. A run that ends without any text has usually exhausted that budget in the middle of zooming. The recipe responds with a single plain turn that offers no tools. It adds a user message to `transcript`, the conversation so far, and makes one ordinary request:

```python
transcript.append({
    "role": "user",
    "content": (
        "You have used your zoom budget. Answer the original question now, "
        "based on everything you have seen."
    ),
})
wrap_up = client.beta.messages.create(model=model, max_tokens=8192, messages=transcript)
```

The text of `wrap_up` becomes the answer.

**Does every project need this custom tool?**

Not always. When Claude runs in an agent framework that offers code execution, building the tool may be unnecessary. Such an agent typically writes a crop-and-magnify script of its own at the moment it needs one, which delivers the same pattern without a developer-defined `zoom` function.